# Troubleshooting: Claude Desktop settings that stopped working after October 7, 2026

Several managed configuration keys were given replacement names in Claude Desktop v1.40609.0 (2026-08-27). The old names were accepted until October 7, 2026, 12:00 PM Pacific Time. If behavior changed around that moment without anyone editing the configuration, search it for the names below.

**Symptom: desktop extensions are disabled, or only signed ones load.**
Look for `isDxtEnabled` and `isDxtSignatureRequired`. After the cut-off these names are unreadable, and the restriction persists until they are updated. Rename them to `isDesktopExtensionEnabled` and `isDesktopExtensionSignatureRequired`.

**Symptom: every user is asked to consent to values delivered by the bootstrap URL** (the address that serves remote configuration).
The likely cause is `trustBootstrapLocalExec`. Once the cut-off has passed the key reads `false`, which produces the consent request for each user. The replacement is `trustBootstrapDelivery`.

**Symptom: end-user attribution stays off although it was turned on.**
Check the capitalization. The deprecated spelling is `enduserAttribution`, and the current one is `endUserAttribution`, with a capital U. With the old spelling, the key reads `false` after the cut-off.

**Symptom: custom headers are missing from inference requests.**
A configuration that still depends on `inferenceGatewayHeaders` sends no custom inference headers after the cut-off. Move the headers to `inferenceCustomHeaders`, written as a JSON object such as `{"Name": "value"}`.

| Deprecated name | Current name |
| - | - |
| `isDxtEnabled` | `isDesktopExtensionEnabled` |
| `isDxtSignatureRequired` | `isDesktopExtensionSignatureRequired` |
| `trustBootstrapLocalExec` | `trustBootstrapDelivery` |
| `enduserAttribution` | `endUserAttribution` |
| `inferenceGatewayHeaders` | `inferenceCustomHeaders` |